A reporting job that only looks at Claude Enterprise groups needs less access than a job that reshapes them. Looking up a group or seeing who belongs to it is a read, which the `read:rbac_groups` scope on an Enterprise Admin API key allows, as does the read-only `read:org_audit` scope. Anything that changes state requires `write:rbac_groups`: making a new group, giving it a new name, deleting it, or moving people in and out. All of these Admin API requests go to paths beginning with `/v1/organizations/rbac_groups`, which exist only for Claude Enterprise organizations.